The comps-analysis skill in Anthropic's anthropics/financial-services repository states a core principle for building comparable company analyses: use template principles, namely clear structure, statistical rigor and transparent formulas, but vary execution based on context. In its words, the goal is "institutional-quality analysis, not institutional-looking templates". The skill also ranks its own defaults last, since user-provided examples and explicit preferences always take precedence over them.